An instructor preparing a workshop on the computer-use-best-practices project from Anthropic's claude-quickstarts repository wants to show students which code moves the mouse, which code works with web pages, and which lets several steps happen at once.

Three files in `computer_use/tools/` line up with those topics. `computer.py` does screen control with pyautogui, including zoom and key aliasing. `browser.py` drives headless Chromium through Playwright. `batch.py` implements `computer_batch` and `browser_batch`, tools that let the model chain predictable actions in one turn.

For the third lesson, the instructor can explain the condition attached: batching can meaningfully reduce latency and cost on workloads where the model can confidently plan several steps ahead. Any live demonstration belongs in a disposable macOS VM, since running the agent outside a virtual machine is strongly discouraged.